**Who is Claude Security aimed at, and does Anthropic use it on its own side?**

Anthropic answers both points in one line, describing Claude Security as "Built for security teams, used by Anthropic." The intended users are security teams, and Anthropic says that it uses the product itself. Under that description Anthropic lists features for such teams: details about every finding, targeted patches, webhooks to Slack or Jira, exports for audit, scheduled recurring scans, and human review and approval of every patch. The scans run on Claude Mythos 5.1, and the product is in public beta for Claude Enterprise.